**Two status values that can hide a schema mismatch**

Neither `succeeded` nor `length` mentions schemas, yet each can accompany a Claude response whose structured output failed to match. `succeeded` is the result type that batch results assign to such a response. `length` is the `finish_reason` that OpenAI SDK compatibility reports for it, identical to the value at the token limit. In both cases the underlying Claude API stop reason, on models later than Claude 5.5, is `schema_enforcement_failed`.